**I'm reading through the `k12-lesson-differentiation` skill for the first time. For an ELA lesson, I assume the standard goes into `differentiation.json` word for word rather than as a summary. Is that right?**

Yes. The skill lives in Anthropic's anthropics/k12-teacher-skills repository, and its ELA mapping for `differentiation.json` uses two fields for the standard: `shared.standard_code` and `shared.standard_text`. Together they hold the CCSS-ELA standard (the Common Core English language arts standard), and the mapping says it is entered verbatim, so a paraphrase or short gist does not belong there. A third field marks the subject: `shared.subject` is set to the string `"ELA"`, in capital letters.